**`replay-user-messages` in the TypeScript Agent SDK**

`replay-user-messages` is passed through the `extraArgs` option of the TypeScript Agent SDK (`@anthropic-ai/claude-agent-sdk`), with `null` as its value. It puts peer messages on the stream as replayed user messages. A peer is another agent: an in-process teammate or subagent, or another of your Claude Code sessions. Each replayed peer message carries an `origin`, and its text is in `message.content`. If the option is left unset, the peer's `origin` appears only on the result of a turn that the peer message started.

```typescript
import { query } from "@anthropic-ai/claude-agent-sdk";

for await (const message of query({
  prompt: "Hello",
  options: { extraArgs: { "replay-user-messages": null } },
})) {
  console.log(message);
}
```